**Troubleshooting entry: the console shows a flagged session, but the inbox is empty**

*Applies to:* risk detection on a self-hosted Claude Managed Agents server.

*Symptom:* A session is flagged in the console, and nobody received an email about it.

*Step 1: decide whether an email was due.* The trigger is narrow. A daily check has to find high-risk sessions that are new. Compare your case with the situations below, in which silence is expected.

| Situation | Result |
| --- | --- |
| No daily check found the session as a new high-risk one | No email is sent. |
| The check failed | No email is sent. |
| The check reached the spend limit | No email is sent. |
| A server restart failed the daily check | The email waits for the next daily check. |
| A daily check found the session while the server had no `mail` settings | That session is never emailed about. |
| You dismissed the session | An email comes only if a later review flags it again. |

If a row matches, the mail setup may be fine.

*Step 2: test delivery.* When no row matches, the email should have gone out. Send a test email, then search the server log for two strings:

```text
risk detection email
refused some addresses
```

Do the search before you restart the server.

*Related symptom:* Messages arrive, but they contain no link to the console. That link depends on the `console.url` setting. Give it a value and apply the change. If the server log then contains `console.url is not an https URL`, switch to an `https` address. If it contains `console.url carries a path`, keep only the scheme, host, and port.